**Questions and Answers: Working with Claude and Anthropic at IG Group**

The answers below come from Anthropic's case study of IG Group, an online trading and financial services company that uses Claude for Work. Olga Pirog leads IG Group's Data and AI transformation team.

**What problems was IG Group trying to solve?**
The company operates across multiple international markets under heavy financial regulation. Its teams must deliver high-quality content in different languages, handle complex regulatory requirements and react quickly to market changes. IG Group wanted an AI solution that understood financial context, strengthened cross-team collaboration, accelerated content production and cut reliance on external agencies.

**Did non-technical employees need much training?**
Pirog said they did not. For non-technical stakeholders, she said, Claude's natural conversation style made adoption seamless, and neither complex setup nor extensive training was needed once access was provided.

**How do technical staff use Claude?**
Analysts have it write SQL queries and automate routine data processing. Technical teams apply it to quality assurance (QA), and development teams report that Claude helps expedite QA processes "to an unprecedented speed."

**Is Claude used for advice as well as tasks?**
Yes. Employees consult it as a strategic advisor to find blind spots, with prompts such as "If you were my coach, how would you critique this?" The case study calls this invaluable when preparing executive communications aimed at particular stakeholders.

**How did IG Group rate Anthropic as a partner?**
Pirog said Anthropic stood out for its commitment to supporting the implementation, including navigating difficult stakeholder conversations and complex approval processes. She also said, "Anthropic is the only generative AI company that delivered on time, all the time."